# Worked example: routing four Claude Code help requests

Priya answers Claude Code questions for her engineering team. Four requests arrive in one morning.

**Request 1.** A new hire installs Claude Code and the shell prints `command not found`. Priya points him to the "Troubleshoot installation and login" page, which handles installation errors, including TLS failures during setup. The error reference at code.claude.com/docs/en/errors is for runtime errors and their recovery steps, along with checks for responses that seem off when no error is shown.

**Request 2.** A designer using the Desktop app asks whether the error reference helps her, since she never opens a terminal. It does. The Desktop app and cloud sessions wrap the same Claude Code CLI, so runtime errors and recovery commands carry across all three. Priya adds one caveat: wrapper and IDE errors come from the launching program and not from Claude Code itself, so they fall outside that rule.

**Request 3.** Two developers both report `Request timed out`. Priya asks each for the full text. One message mentions the developer's internet connection, which makes it a network error. The other has no such mention, so Priya routes it to server errors.

**Request 4.** A team lead sees `Usage is paused for your organization`. The remedy for this message is to contact Anthropic support, so Priya sends him to support.claude.com.

| Message | Where Priya sends it |
| :- | :- |
| `command not found` during installation | Troubleshoot installation and login |
| `Request timed out`, internet connection mentioned | Network errors |
| `Request timed out`, no such mention | Server errors |
| `Usage is paused for your organization` | Anthropic support |